**Q: Made-up citations worry me. What is Claude supposed to do in /claim-chart when it can't produce a cite?**

It is told to mark the cell `needs-evidence` or `gap` and not to fabricate a cite. The /claim-chart skill in the litigation-legal plugin of Anthropic's claude-for-legal repository treats every pin cite (an exact locator such as column/line, page, deposition page:line, Bates or ¶) as a claim about the underlying document, and the attorney is the one who verifies it. A second guardrail covers attribution: each verbatim quote must have its origin recorded in the companion CSV and in the spreadsheet's hidden source column. The skill's stated position is that "A quote without a source is not evidence."